# How to rerun setup on the first Docker Compose host of an MCP tunnel

Use this procedure for a Claude Enterprise MCP tunnel on Docker Compose when the setup component issues the server certificate and the first host had the wrong `TUNNEL_DOMAIN` or `TUNNEL_ID`. It doesn't apply when only an added host is wrong. Research preview tunnels need release 3.0.0 or later. Start with the first host's `.env` edited and any credentials for the correct tunnel in hand, and work in the deployment directory.

Decide which setup command you need before step 1, because step 2 follows it immediately.

1. Delete the domain that setup stored on the first host.

   ```bash
   sudo rm data/tunnel-domain
   ```

2. Run setup. With no setup token for the correct tunnel, the whole command is `docker compose run --rm -T setup`. With a token, use this form and paste the token at the prompt:

   ```bash
   (
     printf 'Setup token: '; read -rs API_TOKEN; echo
     export API_TOKEN
     docker compose run --rm -T -e API_TOKEN setup </dev/null
   )
   ```

   The token reaches setup through the `API_TOKEN` environment variable, and the log ends with `init completed successfully`.

3. Apply the change on the first host.
4. Visit every host that you added from this one. Correct its `.env`, and store a connect token if the ID is new.
5. Copy the new certificate to those hosts. That copy applies the change on them.

Setup writes its certificate authority (CA) and the proxy's server certificate to `data/`. When it finds a CA there, it keeps that CA, so the rerun doesn't replace it.

Should setup fail in step 2, correct the setup error and run the same command again.